# Questions and answers: Claude plugins in chat, Cowork, and Claude Code

A Claude plugin packages skills, connectors, and sub-agents, and it can also carry commands, hooks, and MCP servers. Which parts are active depends on where it is used.

**Why are parts of my plugin gray in chat?**
Those are its hooks and sub-agents, which run in Claude Cowork and Claude Code but not in chat. Skills and commands work in all three places.

**How do I see a plugin's skills?**
Type "/" or click the "+" button in chat or Cowork, then click any skill for details. In Cowork, typing `/plugin-name:command` runs a plugin's command.

**What runs in Claude Code?**
The whole plugin runs on your computer, including skills, sub-agents, hooks, and MCP servers.

**Does a plugin's local MCP server work in chat?**
No, it runs only in Cowork and Claude Code. A local MCP server has the same permissions as any other program you run on your computer, so install plugins only from sources you trust. An Enterprise admin may have limited which plugins you can install or disabled local MCP servers altogether.

**What do bundled connectors do?**
Connectors link Claude to services such as Google Drive, Gmail, Slack, and DocuSign. When a plugin bundles them, the services a workflow needs are set up without you connecting each one.

**Can a custom connector in Cowork reach a server on my private network?**
Cowork connectors reach external services through Anthropic's cloud, not your local network. A custom connector has to point to a server reachable over the public internet from Anthropic's IP ranges.